Whether `ThinkingConfigDisabled` works on Claude Opus 5 depends on the effort level in the same request. This Java SDK config switches thinking off, and the Claude API accepts it for that model at `LOW`, `MEDIUM` or `HIGH` effort. Paired with `XHIGH` or `MAX`, it returns a 400. The rule is specific to Claude Opus 5; Claude Opus 5.5, Claude Opus 5.6 and Claude Sonnet 5.6 reject `ThinkingConfigDisabled` at every effort.

```java
// highest effort that allows ThinkingConfigDisabled on Claude Opus 5
.outputConfig(OutputConfig.builder().effort(OutputConfig.Effort.HIGH).build())
```